"Is XYZ really a working group? how will maintainership work?" was a question that caused regular tension in both the Community Working Groups and the Steering group of the Model Context Protocol (MCP). Some groups wanted to talk through a topic with no formal obligation to ship anything. A separate group type, centered on discussion and with maintainers taking part only optionally, answered that need: the Interest Group. SEP-1302 (created 2025-08-05, status Final) kept it alongside the deliverable-focused Working Group rather than adopting a single Working Group concept.